**I'm nervous about picking Scan codebase. Does it start burning tokens right away, and what if I have no idea what scope to choose?**

The scan waits for you, and nothing runs until you confirm. After you run `/claude-security` in Claude Code and pick **Scan codebase**, the Claude Security plugin reads your repository and offers either the whole repository or a focused area. If you can't decide, answer "I don't know", and the plugin picks a sensible default for your repository's size.

Before confirming, keep three things in mind. A scan may take a while, it may use a significant number of tokens, and Claude Code has to stay open until the scan completes.